The `is_error` field in a `tool_result` block tells Claude that a text editor tool command failed. The text editor tool, named `str_replace_based_edit_tool` in the Claude API's Messages API, is a client-side tool, so your application runs each command and reports the outcome. On failure, send a `user` message holding a `tool_result` block whose `tool_use_id` matches the failed call, whose `content` describes the problem, and which sets `"is_error": true`.

```json
{
  "role": "user",
  "content": [
    {
      "type": "tool_result",
      "tool_use_id": "toolu_01A09q90qw90lq917835lq9",
      "content": "Error: File not found",
      "is_error": true
    }
  ]
}
```